A tabletop role-playing app lets players run one campaign with Claude as game master for weeks. The developer noticed the history growing without limit and wrote a job that deletes the oldest turns, so the game master now forgets who the players met in the first village.

The Claude API has a beta feature for long conversations called compaction. Once a request's input tokens reach the compaction trigger, 150K by default, the API automatically summarizes the earlier context. The summarizing happens server-side, so the app needs no trimming job or summarizer of its own. Compaction works on Claude Fable / Mythos 5, 5.1 and 5.2, Claude Opus 4.6 and later, and Claude Sonnet 4.6 and later. The summary arrives as a `compaction` block in the response, which the app passes back on later requests.